**Full reply or short summary? A decision guide for Claude for Manufacturing**

The shared reply rules of the Claude for Manufacturing plugin settle how much text a skill puts in its reply. These questions lead to the answer.

**Will someone sign or send it?** Quotes, NCRs (nonconformance reports), 8Ds, RFQ (request for quotation) packages and email drafts are always printed in full. A saved file may accompany the reply but may not replace it, since the delimited blocks and outbound checks all sit in the reply that the person reads.

**Is it one of the three reports?** The morning report, the Operations page and the supplier bid comparison are the exception, because people read them on a page. A cost sheet or an intake form is an ordinary document and is printed in full.

**Did the person ask for the whole report?** The summary applies only then. A request that selects or skips sections, such as "freshness and the rankings, skip OEE this time", is answered in full in the reply and in report order. The same holds for a question, a record the person asked to see, or text to paste. The page may still be saved alongside.

**Was the full page written somewhere openable?** If a publish returned a URL, or an HTML file was saved and the reply names it, the reply shrinks to roughly 150 words and must not exceed 200, counted before sending. If nothing could be written, the page goes into the reply in full.

**Is the report a bid comparison?** Then the summary's slots take sourcing content. The provisional recommendation and its main tradeoff form the headline, the requirements still open before an award are the exceptions, and the next-step question is the decision waiting.